**Q: An extension I dragged into Claude Desktop from an `.mcpb` file now says "Disabled" and "Not allowed in your current organization." Is the file broken?**

That message is about your organization's rules: Claude Desktop turned the extension off. On Team and Enterprise plans, an organization can limit which desktop extensions (local MCP servers packaged with MCPB) its members install. When an extension on your **Extensions** page shows **Disabled** and **Not allowed in your current organization.**, the fix goes through an Owner. In general, ask an Owner to allow the extension. Because yours came from an `.mcpb` file, ask the Owner to upload it and add it to the allowlist. You can then install it from the directory, which you reach with **Browse extensions** on the **Extensions** page.